**Telling a code grader which validator applies**

A code grader that has separate syntax validators for JSON, Python and regex must be told which one fits each output. The Claude Academy course "Claude with Google Cloud's Vertex AI" puts that information in the dataset itself: each test case specifies its expected output format in a `format` field next to the `task`.

```json
{
    "task": "Create a Python function to validate an AWS IAM username",
    "format": "python"
}
```

When a prompt generates the dataset, showing `format` in that prompt's example output structure produces the field automatically.